No extra flag is needed for Claude Sonnet 5.6 to reason about a tool result partway through a Messages API loop. Adaptive thinking already includes that ability, and the Messages API has it on by default. The feature is called interleaved thinking. A developer who looks for its own on switch won't need one on models where its status is available. Only Claude Haiku 4.5 and Claude Opus 4.5 take more setup, since both depend on a beta together with extended thinking, which is deprecated.